**Surely a compliance key only sees what the owner who made it can see?**

*Our primary owner will create a Compliance Access Key with `read:compliance_user_data`. I figured it's limited to chats she already has open to her in claude.ai.*

It isn't limited that way. A Compliance Access Key with `read:compliance_user_data` can read every chat, file, project, and session transcript in every organization the key covers, including content the primary owner has not seen.

Through the Claude Compliance API, the scope grants reading user chats, messages, files, projects, session metadata and transcripts, organization users, user preferences, and group members. Treat such a key like a production database credential: keep it in a secrets manager, never in source control or SIEM forwarder configuration.